**Every contract has one right summary, so Claude just has to find it. Why would I need to give it instructions?**

That premise is wrong: no legal document has a single correct summary. A summary of a sublease could center on rent and dates, or on who handles repairs, or on the landlord's consent, and each of those versions could be accurate. When a request gives no clear direction, it can be difficult for Claude to determine which of these details belong in the output.

For optimal results, identify the specific information you want before you ask Claude to summarize. With a sublease agreement, that could mean naming the parties involved, property details, term and rent, responsibilities, consent and notices, and special provisions.